**I got a response from an MCP server with no error in it, but it says `"input_required"`. Did my request work or not?**

It hasn't finished yet. In the Model Context Protocol (MCP) specification, version 2026-07-28, results are polymorphic: a server can return different structures depending on how the request turned out. The `resultType` string inside `result` tells your client how to parse and handle the object.

- `"complete"` means the request completed successfully, and the result holds the final content.
- `"input_required"` means the request is incomplete and more information is needed to process it. The result then contains an `InputRequiredResult` object with the additional information needed.

Read `resultType` before you parse the rest of `result`. For your response, look at the `InputRequiredResult` object and don't treat it as final content.